Consider a TypeScript service that handles each streamed event from the Claude API as it arrives and never needs the assembled reply. Accumulating a final message would use memory for nothing. The Anthropic TypeScript SDK has a leaner path than its accumulating helper `client.messages.stream(...)`: the service receives an async iterable of Server-Sent Events (SSE) and reads it with `for await (const messageStreamEvent of stream)`. The trade-off is that no final message object is built for you. This path is `client.messages.create()` with `stream: true` in the request.